**Q: Env vars for a user-level Zoom Team Chat app?**

Four variables cover it. The Zoom plugin's Team Chat environment setup guide, in the anthropics/knowledge-work-plugins repository, gives this `.env` file for an app that uses the Team Chat API for user-level messaging:

```bash
# .env file
ZOOM_CLIENT_ID=your_client_id_here
ZOOM_CLIENT_SECRET=your_client_secret_here
ZOOM_REDIRECT_URI=http://YOUR_DEV_HOST:4000/auth/callback

PORT=4000
```

`ZOOM_CLIENT_ID` and `ZOOM_CLIENT_SECRET` hold the app's credentials, found under App Credentials → Development. `ZOOM_REDIRECT_URI` is the OAuth callback endpoint, and the value shown is the local development form. `PORT` is set to 4000, which matches the port in that URL. The bot-specific values (Bot JID, webhook secret token and Account ID) are required only for the Chatbot API, so this file leaves them out.